List Session Thread Events and Stream Session Thread Events read the events of one session thread in Claude Managed Agents on Amazon Bedrock. Both use `GET`:

```
GET /anthropic/v1/sessions/{session_id}/threads/{thread_id}/events
GET /anthropic/v1/sessions/{session_id}/threads/{thread_id}/stream
```

The thread stream path ends in `/stream` directly after the thread ID. That differs from the session-level stream, whose path ends in `/events/stream`.